**I assumed every employee's ask for a connector would come back as its own record with its own ID. Where do I find the request ID?**

There isn't one. In the beta Connectors API for Claude Enterprise organizations, a Connector Request is a single `BetaConnectorRequest` object, with `type` set to `"connector_request"`, that gathers all the requests your organization's current members made for one directory connector. If five current members ask for the same connector, you get one object covering them.

Because the object has no ID of its own, you address it through the connector: use `directory_connector.id`, which is the value you put in the path of `GET /v1/organizations/connector_requests/{directory_connector_id}`.